**Q: We run Claude Code against a Microsoft Foundry deployment hosted on Azure. I assumed Claude would use `WaitForMcpServers` from the start for slow MCP servers, but it doesn't. Is that a bug?**

It's expected. On a Microsoft Foundry deployment hosted on Azure, Claude begins on the tool-search path rather than with the `WaitForMcpServers` tool. Claude Code learns of the deployment's server-side rejection only from the API, so it can't pick the other path in advance.

Claude Code then switches that deployment to upfront loading of tools. After the switch, when a Model Context Protocol (MCP) server finishes connecting, its tools become available on Claude's next request.